Building and launching tests, then reaching customer insights without switching away from one's own tools, is the purpose behind one plugin in the Claude marketplace. It does this by linking an AI workflow to UserTesting, and it is listed under that name: UserTesting. The short line that introduces it on the marketplace page reads "Real customer insight in your AI workflow."